**Q: I'm adding a small help box to our store's returns page, and it only answers questions about returns. Does Claude need its own search tool for that?**

Probably not. Searching first, where your app runs one search and then calls Claude with the articles it found, suits a feature whose questions are all about one topic. For "How do I return an order?", one search for returns finds the right articles. Your app then sends the Claude API a single request, so the customer gets an answer quickly. The limit is that some questions need more than one search. A question covering both returns and the warranty needs both kinds of article, and one upfront search might not find them all.